**`usage` fields on the first request that caches a system message**

The `usage` block of a Claude Messages API response shows how prompt caching treated the input. Take a request whose system message has `cache_control` on its last block, sent for the first time. `input_tokens` counts only the user message. `cache_creation_input_tokens` counts the entire system message, including any document placed in it. `cache_read_input_tokens` is 0, since the first request has no cache hit.